Claude Duet is a proactive agent from Anthropic, offered as a research preview. A person hands work off to it through messages, and it takes on tasks of all sizes. It keeps working while the person is away. When something matters, Claude Duet waits for the person's ok before going ahead. Anthropic describes it as an agent that understands what needs the user's attention.